**We're indexing a pile of engineering reports and papers for a RAG app. How do I tell whether having Claude add context to each chunk is worth doing for our kind of content?**

That technique, contextual retrieval, has Claude write a short snippet situating each chunk within its source document before indexing. It pays off most in four situations: when the sections of a document have complex relationships with one another, when chunks refer to concepts that are defined somewhere else in the document, when accurate retrieval depends on understanding the document's structure, and when the material consists of technical documents, reports or academic papers. Engineering reports and papers match the last case directly. Check a few of your chunks for terms defined in other sections to see whether the second case applies as well.